Diego's company gave Claude Google access in Slack using a service account key, not a keyless federated identity. Signed Cloud Storage links still get denied, and big Go modules still fail, so he doubts that the known cloud limits explain it.

They do. In Claude Tag, the limits on signed URLs and Go modules that affect federated Google Cloud connections also apply to a connector with a Google service account key, if its **Allowed websites** cover Cloud Storage. The wildcard `*.googleapis.com` covers it. With a signed URL, Google checks the identity's access instead of the signature, and Go's default module proxy redirects to a signed URL on `storage.googleapis.com` (current behavior, may change).

If Claude doesn't need that connector for Cloud Storage, Diego replaces the wildcard in **Allowed websites** with the specific Google API hosts that Claude does need.